Before a small architecture office adds a note-taking plugin to Claude, its IT volunteer wants to know what comes in the package and which address it talks to. He opens the Claude marketplace listing for Wander.md, the plugin for searching, reading, creating and editing notes in Wander.

Under "What's included", the listing names three components. The first, called Wander, connects to mcp.wander.md, which answers his question about the address. The second, wander-notes, handles the notes themselves: it searches, reads, creates, edits and organizes them. The third, wander-onboarding, starts a person on Wander by listing the vaults the connection can see, a vault being where images and files are kept.

His summary for colleagues is one connection, Wander, plus wander-notes and wander-onboarding.